**Questions and Answers: Joining, Running and Ending a Zoom Video SDK Session in Unity**

These answers reflect the Unity Lifecycle Workflow document in the Zoom plugin's Video SDK skill. The Zoom plugin is a Claude plugin for Zoom integrations, found under partner-built in the anthropics/knowledge-work-plugins GitHub repository.

*What does a Unity app join a session with?*
It joins with a topic/session name and a display identity. The join is step 3 of the document's six-step operational sequence, which words it as "Join session with topic/session name and display identity."

*How is local media turned on and off?*
The app uses the APIs of the Unity wrapper, the SDK wrapper that it initialized during setup. Starting and stopping local media both happen after the session is joined.

*Where do participant and media updates go?*
They are applied to Unity scene objects. This is step 5 of the sequence, following local media control in step 4.

*When are resources cleaned up?*
Clean disposal of the wrapper and its resources is the final step. The workflow calls for it in two situations: when the app leaves the session, and when a scene switch occurs.

*What if the app changes scenes?*
Consider an app that has joined a session, started local media and then moves to a different Unity scene. The scene switch is one of the two occasions that the workflow names, so the app cleanly disposes of its resources at that point, just as it would on leaving the session.